**How to plan error logging for a PHP or C# client of the Claude API (September 2025)**

Developers in two more languages gained SDKs in late summer 2025. An SDK is a client library that wraps API calls. The PHP SDK launched on August 27, 2025, and the C# SDK on September 8, 2025, both in beta.

```text
PHP  https://github.com/anthropics/anthropic-sdk-php
C#   https://github.com/anthropics/anthropic-sdk-csharp
```

Two Claude API changes from August 2025 shaped what an error log in either language needed to record.

**Step 1: record the status code and error type together.** On August 11, 2025, Anthropic reported that some customers might see 429 (`rate_limit_error`) errors after a sharp increase in API usage. The cause was acceleration limits on the API. Before that change, comparable spikes had shown up as 529 (`overloaded_error`).

| Period | Error after a sharp usage increase |
|---|---|
| Earlier | 529 `overloaded_error` |
| As of August 11, 2025 | 429 `rate_limit_error` |

**Step 2: record the request ID.** It identifies the individual request that failed. From August 19, 2025, it appeared in two places on an error: the existing `request-id` header and the error response body. The body copy was an addition, so code that read the header had no need to change.

**Step 3: review logic ported from older code.** A team translating a client written in spring 2025 into PHP or C# might carry over a rule that treated only 529 as the sign of a traffic surge. That rule predated the August 11 change and needed a 429 branch.

**Step 4: note the beta status.** Both SDKs were beta launches, which belonged in the project's dependency notes.